**A late cancel in Claude Code voice dictation**

Ending a recording in Claude Code does not immediately remove the chance to discard it. For as long as the transcript of the finished recording is being processed, a user at the prompt can still call the dictation off. Doing so will not undo the user's own changes, because edits or a submission made while recording or processing are kept. Either `Ctrl+C` or `Esc` performs this cancel.